**Comparison: three BigID plugin skills that handle security cases**

The BigID plugin on the Claude marketplace (claude.com/marketplace/plugins/bigid) combines the official BigID MCP connector with skills for exploring, managing and acting on data, which its listing calls optimized. Three of those skills deal with security or risk cases. Two of them triage cases, and the third converts cases into tickets.

| Skill | Cases it works on | What it does |
|---|---|---|
| bigid-security-posture | BigID DSPM security cases | Triages them, with credential exposure ranked first |
| bigid-shadowai-and-ai-risk | BigID DSPM security cases scoped to AI risk and Shadow AI | Triages them |
| bigid-create-jira-tickets-for-policy-violations | BigID Security Posture risk cases for a given policy | Turns them into Jira tickets |

The two triage skills both operate on DSPM security cases. For bigid-security-posture, the defining feature is its ranking rule: credential exposure, meaning passwords, tokens, keys and secrets, goes above everything else. It is intended for questions about security posture or DSPM cases. For bigid-shadowai-and-ai-risk, the defining feature is scope. It is limited to AI risk and Shadow AI, and that scope includes credentials or regulated data sitting inside AI/LLM platforms, vector stores, model packages and training datasets.

The Jira skill has a different job. Given a policy, bigid-create-jira-tickets-for-policy-violations takes the BigID Security Posture risk cases for that policy and creates one Jira ticket per data source. The listing says to use it when a user wants to "ticket," "file," or "track" BigID findings.